**First week with Anthropic's Python SDK. I found `client.messages`, but how do I measure a system prompt plus one user message without asking Claude to reply?**

Call `count_tokens` on `client.messages`, passing the model, the system prompt and the messages:

```python
client = anthropic.Anthropic()

response = client.messages.count_tokens(
    model="claude-opus-5-6",
    system="You are a scientist",
    messages=[{"role": "user", "content": "Hello, Claude"}],
)

print(response.json())
```

For this request on `claude-opus-5-6`, the printed output is `{ "input_tokens": 14 }`. That figure is the total number of input tokens in the request you described, and it is an estimate that can differ slightly from what creating the message uses. Set `model` to the model you plan to send the prompt to, because tokenizers differ between Claude models.